Ingrid administers IT for a company with two Slack workspaces and dozens of channels. Staff have begun letting Claude read their own calendars and inboxes from those channels, and she has been drafting a checklist to visit each channel and set review rules one by one.

She can drop the checklist. Claude Tag manages personal connectors, the tools members add to their own claude.ai accounts, in one place for the whole organization. On Team and Enterprise plans, an admin goes to `claude.ai/admin-settings/claude-tag` and selects the **Personal connectors** tab under **Claude's access**. The settings on that tab apply to every workspace and channel, so one change covers both of Ingrid's workspaces.

The tab governs what Claude holds for review. It has a **Sensitive information requiring review** section and, on the Enterprise plan only, a switch that requires review of every result.